# Waypoint files in the asset-comps skill

The asset-comps skill in Anthropic's anthropics/life-sciences GitHub repository maps the competitors of one drug, called the subject asset, in three phases. Its resumable state is kept in waypoint files, all stored in `<workdir>/waypoints/`. The skill instructs Claude to read these files on startup and to write them after each phase.

There are four waypoint files. `progress.json` controls the loop. `enumeration.json` belongs to Phase 1 and lists all competitors found. `findings.json` belongs to Phase 2 and accumulates the research findings. `competitive_map.md` is the Phase 3 final output, and its Markdown structure is specified in `references/03-synthesis.md`.

`progress.json` is marked as required and is written after every phase or revision. It has four fields. While work is under way it looks like this:

```json
{
  "complete": false,
  "output_file": null,
  "current_phase": "enumeration",
  "iteration_notes": "[running log of what each phase did and the choices made]"
}
```

When the run is finished, `complete` is `true`, `output_file` is `"competitive_map.md"` and `current_phase` is `"synthesis"`.

The `iteration_notes` field is cumulative. It holds a running log of what each phase did and which choices were made, and the instruction for it reads: "Add to `iteration_notes` at each write. Never drop or replace what's there." The completed file therefore contains the notes so far with the last phase's notes added.